**Is leaving out `initial_events` a latency penalty in Claude Managed Agents? I'd rather create the session now and send the task a bit later, but I don't want the agent's first tool call stuck waiting for a sandbox.**

Leaving it out doesn't delay the sandbox. In Claude Managed Agents (beta), a create request with no `initial_events` registers the session and starts no work; the agent stays inactive until you send the session an event. The environment's sandbox follows its own schedule and starts provisioning as soon as the session is created, so the first tool call does not wait on it. If you search your SDK for the field, it is `initialEvents` in Java and PHP and `InitialEvents` in C# and Go.